**I edited `files.store` on Compose. Can I restart right away?**

*Self-hosted Claude Managed Agents on Docker Compose. A quick restart should pick it up, right?*

Not right away. Every change to `files.store`, the file store setting for the Files API (preview), follows this sequence:

1. Stop your clients, and check from a separate terminal that no session is `running`.
2. Wait 1 minute longer than `CMA_SANDBOX_MAX_IDLE`, or 2 minutes if that variable isn't set. This lets idle sandboxes save their memory store files.
3. Restart from your Compose terminal:

```bash
docker compose stop sandbox
docker compose up -d --force-recreate cma-server sandbox
```

4. Run `docker compose logs cma-server | grep 'file store'` and confirm that the store test passed.
5. Confirm that `docker compose logs sandbox` shows `sessions get their files under /mnt/session`.

Start clients again once both checks pass.